Tracking down a Pine Labs order through Claude does not require the Pine Labs order ID, because the merchant's own reference works too. A transaction can be searched by its ID, and orders and refunds can be pulled for a range of dates. Full status and the payment-method breakdown come with these lookups, which are a feature of the Claude marketplace plugin Pine Labs Payments Assistant.